A printed note that names the credential in use appears when several credentials are set at once during command-line work with Claude Models on Google Cloud (Anthropic managed). Some configurations halt the command with an error. Two examples are a configuration profile name that matches no existing profile and a partial set of Anthropic's federation variables, which include `ANTHROPIC_ORGANIZATION_ID` and `ANTHROPIC_IDENTITY_TOKEN`. Both the note and these errors come from the `ant` CLI.